An online coding school has an agent try exercises in its in-browser editor. The handler author must parse requests to select everything, delete two characters, or confirm a line, and isn't sure what separators to expect.

The `key` member of the browser use tool (`browser_toolset_20260801`) on the Claude API uses three forms in its `text` input. A lone name presses one key (`"Enter"`). A `+` joins keys into a chord (`"ctrl+a"`). Spaces separate keys into a sequence:

```json
{ "text": "Backspace Backspace" }
```

An optional `repeat` runs from 1 to 100 and defaults to 1. Keeping a key or chord down is a different member, `hold_key`, whose `duration` is 0 to 30 seconds. The API states those ranges to the model, for example `claude-opus-5-5`, without enforcing them, so the school's handler validates them.